**I copied `caller.tool_id` into my `tool_result`. A colleague says that's the wrong field. Who's right?**

Your colleague. In programmatic tool calling on the Claude API (code execution tool `code_execution_20260120` or later), a tool call made by Claude's code arrives as a `tool_use` block. Its `caller.tool_id` is a `srvtoolu_...` value identifying the `server_tool_use` block, meaning the code execution run that made the call. That value is useful for matching calls to runs. Your `tool_result`, however, must reference the `tool_use` block's own `id`. In Python:

```python
{
    "type": "tool_result",
    "tool_use_id": "toolu_def456",
    "content": '[{"customer_id": "C1", "revenue": 45000}, {"customer_id": "C2", "revenue": 38000}, ...]',
}
```

So take `toolu_def456` from `id` and leave `srvtoolu_abc123` out of `tool_use_id`.